As a freelancer, Beatriz runs Claude Code tasks for three clients at once. When she sits down to work on the bakery's website, she wants to see only that project's jobs, and later she'd like a machine-readable list to feed into a small script.

Three forms of one Claude Code command cover her day:

```bash
claude agents
claude agents --cwd ~/clients/bakery
claude agents --json
```

Plain `claude agents` opens agent view, the single screen for all background sessions, which shows what is running, what needs input, and what is done. Agent view is in research preview. Adding `--cwd <path>` opens the same view scoped to sessions started under that path, so Beatriz sees just the bakery work. With `--json`, Claude Code prints sessions as a JSON array and exits, which gives her script its input.